**Q: I've noticed that deep into a long computer use run, Claude seems to stop using some of the tools I gave it. Has Anthropic said anything about that?**

It has. Anthropic's May 13, 2026 guide to computer and browser use, covering Opus 4.6, Sonnet 4.6, Haiku 4.5 and Opus 4.7, reported that on long sessions the executor model (the one running the agent loop) can forget which tools are available or which it should prefer. Two short reminder patterns helped in Anthropic's testing. A batch reminder nudges the model back toward `computer_batch` or `browser_batch`, which run several actions in one call. An advisor reminder recalls that the advisor tool is available for planning. The guide lists both among experimental techniques that show promise but aren't yet blanket recommendations.